**Q: What's the actual risk in letting Claude run page scripts if my container has open internet access?**

Data can leave. A script run through `javascript_exec`, an off-by-default member of the browser toolset class (beta, Claude Python and TypeScript SDKs), can send the page's content to any address that the browser can reach. The URL policy won't catch this, because it checks only the URL in a `navigate` call.

Leave `javascript_exec` disabled unless egress rules, the network rules on the browser's outbound traffic, limit connections to the hosts the task needs. With a hosted browser, the provider controls egress and your own egress policy doesn't apply, so find out what that browser's network can reach. Enabling the member also requires a `confirm` callable, or the constructor raises a configuration error.